**The `user-research-synthesis` skill**

`user-research-synthesis` is a skill included in Anthropic's Product Management plugin, found in the knowledge-work-plugins repository on GitHub. It covers four areas of research work: thematic analysis, affinity mapping, persona development, and opportunity sizing. It is one of the plugin's seven skills, and the plugin also provides a `/synthesize-research` command for synthesizing interviews, surveys, and tickets.